**Federation rules mint single-workspace tokens**

A federation rule (the `FederationRule` object in the Claude API) binds an external OIDC identity to Anthropic and mints OAuth access tokens. Each token it mints is scoped to a single workspace, and that workspace must be one where the rule is enabled. A rule can be enabled for more than one workspace. In that case the token still covers just one of them, and the caller chooses which one at exchange time.